A workflow that supplies no custom filtering file still gets false positive filtering during automated security review. In that case built-in default instructions apply: a comprehensive set of exclusions and filtering criteria, which the documentation says are tuned to work well for most applications. This is how the Claude Code Security Reviewer GitHub Action behaves whenever a workflow leaves out the file that `false-positive-filtering-instructions` would otherwise point to.